**Workflows in Agent Skills that contain no code**

A workflow in an Agent Skill is a complex task written out as ordered steps for Claude to follow. Scripts are not a requirement. The checklist pattern suits any complex process with multiple steps, and pure analysis work such as research synthesis qualifies.

The pattern has three written parts. First comes a line telling Claude to copy the list. Next is a code block of unchecked items. Last, each step receives a bold heading with its instructions underneath. The opening of a research synthesis workflow looks like this:

````markdown
## Research synthesis workflow

Copy this checklist and track your progress:

```
Research Progress:
- [ ] Step 1: Read all source documents
- [ ] Step 2: Identify key themes
- [ ] Step 3: Cross-reference claims
- [ ] Step 4: Create structured summary
- [ ] Step 5: Verify citations
```

**Step 1: Read all source documents**

Review each document in the `sources/` directory. Note the main arguments and supporting evidence.
````

The remaining steps have Claude look for patterns across the documents, confirm that each major claim appears in the material, and organize the findings by theme. Claude pastes the checklist into its response and marks items complete along the way, so the developer and Claude share a view of progress. Checklists of this kind are intended for particularly complex workflows.

The last step doubles as a gate:

```markdown
**Step 5: Verify citations**

Check that every claim references the correct source document. If citations are incomplete, return to Step 3.
```

Incomplete citations therefore route Claude back to cross-referencing claims, which is the step where it notes which document supports each point.